**MCP server shows "failed" instead of offering OAuth sign-in**

*My header script returns a bearer token that the MCP server rejects on connect. I expected Claude Code to switch to OAuth, but it only says the connection failed. Why?*

Once the output of a `headersHelper`, the command that generates an MCP server's headers, contains an `Authorization` header, Claude Code treats that credential as the server's authentication. OAuth isn't used as a fallback for that server.

A rejection of the helper's credential at connection time is reported as a failed connection, not as a server needing authentication. Correct whatever credential your script returns, then reconnect from `/mcp`, which makes Claude Code run the helper again.